To list the QoS Summary for the participants of a Zoom meeting, an integration sends a GET request with the meeting's ID in the `{meetingId}` position:

```
GET /metrics/meetings/{meetingId}/participants/qos_summary
```

This endpoint is one of two Dashboards-tagged operations in the Zoom QSS API, as inventoried by the Zoom plugin for Claude in anthropics/knowledge-work-plugins. Its operation ID is `dashboardMeetingParticipantsQOSSummary`.